**Incident retrospective: a slow Claude agent with no trace to inspect**

*What happened.* For an afternoon, our invoice-sorting agent on the Claude API responded slowly and some runs failed. Our logs showed only that requests had started and ended, so we could not tell which model request or tool use was responsible.

*Gap.* We had never enabled OpenTelemetry tracing. Claude traces break each request into spans, one per step, and are meant for debugging failed or slow requests and tracking latency.

*Why it stayed off.* An engineer had checked Anthropic's tracing partners, failed to find our in-house collector, and concluded that tracing was unavailable to us. That conclusion was wrong. A platform outside the partner list can receive Claude API and Anthropic SDK traces as long as it accepts the OpenTelemetry Protocol (OTLP), and ours does.

*Options raised for later.* If we replace the in-house collector, these partners came up:

- For agent problems like this one: Sentry, which is aimed at debugging broken code and misbehaving agents, and Raindrop, which offers agent monitoring and simulations.
- For observability overall: New Relic, an intelligent observability platform; Dynatrace, observability built for the age of AI; and Honeycomb, an observability platform for the new shape of software.
- For security alongside observability: Datadog, with AI-powered observability and security, and Splunk, which observes, evaluates and secures agents.

*Actions.*

1. Set up SDK tracing in code, which needs no special permission.
2. Have an Admin add our collector as an API tracing destination in the Claude Console or with the Admin API.
3. With both enabled, confirm that a request's SDK and API spans appear in one trace.